An `mcp_toolset`, also called an MCPToolset, is an entry in the `tools` array of a Claude Messages API request that uses the MCP connector (beta). The connector links the API to remote Model Context Protocol servers, and the toolset configures which of one server's tools are enabled and how. Two string fields are required: `type`, which must be `mcp_toolset`, and `mcp_server_name`, which must match a server name defined in the request's `mcp_servers` array.

```json
{
  "type": "mcp_toolset",
  "mcp_server_name": "example-mcp"
}
```